**Q: Is there a separate endpoint I have to onboard to get security control attestation changes out of Anthropic's Compliance API? My collector calls `/v1/compliance/activities` today.**

There is nothing new to onboard if that collector reads the whole Activity Feed. Security posture activities, which record changes to an attestation (a person's recorded statement about a security control), come through `GET /v1/compliance/activities` with the type `org_security_control_attestation_updated`.

The condition is your filter. Look at the query for `activity_types[]`: if the parameter is absent, or it does not leave this type out, these activities already reach you. A filter that lists only other types excludes them.

Receiving them is not quite the whole job. Confirm that your handler passes through values it does not recognize, and that you re-read past windows, because these activities can become queryable late.